A correct `plugin_` ID can still be turned away when you try to put it on a Claude Tag Bundle, the object that gives Claude tools in Slack. The beta Claude Tag API for Claude Enterprise organizations rejects plugins that don't meet its conditions for adding plugins. For a plugin published by your own organization, the ID itself comes from the `id` field of a Plugins API listing filtered with `owner_type=organization`.